**Giving Claude Code MCP servers in a GitHub Actions workflow**

To make MCP servers available to Claude Code in a workflow step, you can keep their definitions in a JSON file and point to it, or write the JSON straight into the workflow as a string. In Anthropic's Claude Code Base Action both routes end at the same flag, `--mcp-config`, placed inside `claude_args`. The inline form wraps the JSON in single quotes:

```yaml
- name: Run Claude Code with inline MCP config
  uses: anthropics/claude-code-base-action@beta
  with:
    prompt: "Your prompt here"
    claude_args: >-
      --mcp-config '{"mcpServers":{"server-name":{"command":"node","args":["./server.js"],"env":{"API_KEY":"your-api-key"}}}}'
      --allowedTools "Bash(git:*),Read,Glob,Grep"
    anthropic_api_key: ${{ secrets.ANTHROPIC_API_KEY }}
```